**Q: I'm a bit lost. In the Kotlin MCP chatbot, is one object talking to both Claude and the MCP server, or are there two?**

There are two, held by one class. In the Model Context Protocol (MCP) "Build an MCP client" tutorial for Kotlin, `MCPClient(apiKey: String)` contains an Anthropic Java SDK client for calling Claude and an MCP Kotlin SDK `Client` for talking to the server.

```kotlin
private val anthropic = AnthropicOkHttpClient.builder()
    .apiKey(apiKey)
    .build()

private val mcp: Client = Client(
    clientInfo = Implementation(name = "mcp-client-cli", version = "1.0.0")
)
```

The `anthropic` property is built with `AnthropicOkHttpClient.builder()` and receives the API key passed to the `MCPClient` constructor. The `mcp` property takes a `clientInfo` argument, an `Implementation` that gives the client the name `mcp-client-cli` and the version `1.0.0`.